**Q: My partner keeps asking whether we made money last quarter. Do I need to run a report in FreshBooks before Claude can tell me?**

You don't, according to the FreshBooks connector's listing in the Claude marketplace. The listing says you can ask Claude how profitable your business was last month, last quarter or all year, and get a breakdown of revenue, expenses and profit with "no reports to run, no dashboards to dig through." For your partner's question, you would ask Claude something like "How profitable were we last quarter?" and the answer would be drawn directly from your FreshBooks account. The connector is read-only, so asking leaves your financial data as it was.